**Keeping a delegated task on the parent's model in Claude Code**

Delegated work that stays on whatever model the parent conversation is using is the behavior of a fork in Claude Code. Forks are subagents that start from the full conversation rather than from a fresh context, and their model matches the parent's. For every other subagent, the choice of model follows the subagent model order instead. When you need to know which model a delegated task will use, first check whether the worker is a fork or a non-fork subagent.